`agent_with_overrides` is a `type` value for the `agent` field when creating a Claude Managed Agents session. It overrides the agent's configuration for that one session:

```
type: "agent_with_overrides"
```

The settings that can be replaced are the model, the system prompt, the tools, the MCP servers, and the skills. The override is limited to the session being created, and the agent itself is unchanged.